**I figured Claude Tag's "you're near the budget" notice would go quietly to the person who made the request. Why did my whole channel see it?**

That is how it works. The heads-up that Claude Tag posts in Slack at 75% and 90% of a monthly spend limit appears at the top level of the channel Claude was working in when usage crossed the threshold. Everyone in that channel sees it, not only the people in the thread that triggered it.

Usage in a one-to-one DM with Claude doesn't post a heads-up. The spend limit itself is the cap on how much of the organization's usage balance Claude Tag can use each month.